A team member on a Claude Team or Enterprise plan may want to know what usage policies apply to their work with Claude. In Claude for Work, the customer organization is the Controller of the data its Users submit, and it may access and export data such as conversation history, while Anthropic serves as the Processor. Because control sits with the organization, the member should bring questions about Claude usage policies to that organization's administrators.